Fourteen tools, all named with a leading `dm_`, make up the tool list of one commercial leasing plugin in the Claude marketplace. By name, six concern deals, three concern reports, two concern proposals, and one each concerns tenants, pending tasks and object details. This set of 14 belongs to the Yardi Deal Manager plugin.